**Which values can `target` take in a hill-climb round's `summary.json`, and can I leave fields out?**

Four values are allowed: `"system_prompt"`, `"skill"`, `"tools"` and `"code"`. Every field in the file is optional, including `description`, `target` and `suspicious`.

In the `/claude-api hillclimb` loop for improving a Claude app against an eval, `summary.json` is a header that describes one variant (the baseline or a round such as `v1`) in the report. Means and other aggregate stats don't belong there, since the report recomputes them from `results.jsonl`.

```json
{ "description": "Enable web_search tool",
  "target": "system_prompt",
  "suspicious": "val lift not replicated on a second seed" }
```